A standards consultant is assembling a training deck on building privacy into products from the start, and she wants to cite an AI-based customer service tool that earned formal certification for it.

TELUS's GenAI Customer Support tool is such a case. According to Anthropic's customer story about TELUS, the tool became the world's first to achieve ISO 31700-1 Privacy by Design certification. It is powered by Fuel iX, the proprietary generative AI platform that TELUS built and through which it offers models including Claude. The story presents the certification as reflecting TELUS's commitment to AI solutions that prioritize data protection and user trust from the ground up. On her slide, the certification belongs to the support tool specifically, and the "world's first" claim should be attributed to Anthropic's story.